Download and Google Drive are the two ways to take a finished file out of the Claude app. After iterating with Claude on something made through file creation, the user clicks the Download button or opens the file in Google Drive to finalize and share it. In the file preview, the Google Drive icon sits beside the Download button. Generated documents, including reports, memos and technical papers, can be downloaded or exported to Google Drive in one click.